Producing one answer per tool call takes three steps in the beta Anthropic Rust SDK. The input is unpacked into the tool's own Rust type with `let GetWeather { city } = call.parse_input()?;`. The answer is tied to its call with `call.result(format!("It's sunny in {city}"))`. All answers are then gathered with `.collect::<anthropic::Result<Vec<_>>>()?`. The calls themselves come from the Claude API reply through its iterator method, `reply.tool_uses()`.